**Q: I have the ID of one skill. How do I pull up just that skill through the Claude API?**

Use the Get Skill endpoint, which sits in the beta section of the Claude API reference. It is a GET request to `/v1/skills/{skill_id}`, where you replace `{skill_id}` with the identifier of the skill you want. The call retrieves that one skill and answers with a `BetaSkill` object describing it. Against `api.anthropic.com` it looks like this, with the ID stored in `$SKILL_ID`:

```bash
curl https://api.anthropic.com/v1/skills/$SKILL_ID \
    -H 'anthropic-version: 2026-10-21' \
    -H "Authorization: Bearer $ANTHROPIC_API_KEY"
```

A successful request comes back with HTTP status 200 and a JSON body.